The Lovable plugin for Claude Code accepts requests in natural language as well as through its slash commands. Instead of typing `/lovable:build`, `/lovable:iterate` or `/lovable:db`, a user can simply ask, and the plugin's tools will handle the request. Its marketplace listing gives two examples of such phrasing: "deploy my Lovable project" and "check the database status for my app".